**Questions that arrive in the middle of a background job**

Ines builds a host application for travel agents that connects to Model Context Protocol (MCP) servers. A long itinerary job sometimes pauses to ask the agent something or to request model output. Since the agent started the job, Ines considers letting those mid-job requests skip the handling she applies elsewhere.

She must keep it. In the Tasks extension, `io.modelcontextprotocol/tasks`, a task's `inputRequests` carry elicitation payloads (requests for the user) and sampling payloads (requests for the model) from the server through the client. SEP-2663 (created 2026-04-27, Final) says hosts MUST apply the same trust model to these payloads as they would to standard elicitation and sampling requests, because a task is not a higher-trust channel.

Ines applies her standard elicitation and sampling safeguards to each entry in `inputRequests`, then submits the responses with `tasks/update`.